The binder-gauntlet skill, in Anthropic's anthropics/life-sciences GitHub repository, validates de novo designed protein binders with two sets of per-design checks. Part A is a binding-validation gauntlet of eleven checks: A1 out-of-objective re-prediction, A2 monomer refold, A3 controls, A4 consensus rule, A5 function/epitope test, A6 specificity panel, A7 binding-dead mutants, A8 self-association, A9 native context, A10 pose persistence and A11 physics-lite interface metrics. Part B is a developability profile of ten items, numbered B1 to B10, that runs on CPU.